**Q: I've set up tool-related hooks in Claude Code already. Which events cover Claude finishing, a subagent finishing, and me sending a prompt?**

Three Claude Code hook events match those moments, according to Anthropic's December 11, 2025 hooks article. Stop fires when Claude finishes responding, and it is commonly used to verify task completion, run tests or generate summaries. SubagentStop fires when a subagent completes, as opposed to the main agent, and serves to validate the subagent's output or trigger follow-up actions. UserPromptSubmit fires when you submit a prompt, and its common uses are injecting sprint context, validating requests and adding dynamic context.